**Missing tag event for a chat that moved to the cloud**

*I believed every tag edit on a remote session fires `ccr_session_tags_updated`. One session that continues a chat was retagged and my handler saw nothing.*

There's an exception for exactly that case. If a chat continues in a remote session (one that runs in the cloud), changing that session's tags writes `claude_chat_tags_updated` to the Compliance API Activity Feed in place of `ccr_session_tags_updated`.

Have your handler read both activity types to follow tag changes on remote sessions in an eligible Claude Enterprise organization. Polling the session list by `updated_at` isn't a substitute, since it can miss tag changes.